Claude for iOS and Claude for Android are the two interfaces that give access to Anthropic's Claude on mobile devices. Each is named after the mobile operating system that it serves: Claude for iOS is for iOS devices, and Claude for Android is for Android devices. They sit alongside Chat (claude.ai), Claude Desktop, and the Claude Console / API among the ways to reach Claude.